**Q: `client.Organization.Federation.Issuers.Delete` doesn't compile in my Go project. External keys have a Delete, so surely issuers do too?**

They don't. In the Anthropic Go SDK (anthropic-sdk-go), federation issuers have an `Archive` method instead of a `Delete` method. Call `client.Organization.Federation.Issuers.Archive` with a context and the issuer's ID as a string; it takes no params struct. The HTTP request is a POST, not a DELETE, and it goes to /v1/organizations/federation_issuers/{federation_issuer_id}/archive. The method returns `*anthropic.FederationIssuer` and an error, which is the same type that the issuer `New`, `Get` and `Update` methods return.

```go
// client is your SDK client, federationIssuerID is a string
issuer, err := client.Organization.Federation.Issuers.Archive(ctx, federationIssuerID)
if err != nil {
	return err
}
```